To try out a different system prompt for a single run in Claude Managed Agents, a developer can change it at the session level. The model and tools can be swapped the same way. These three settings, `Model`, `System` and `Tools` in the Anthropic Go SDK, are defined on the existing agent, and a session's replacement values last for that one session. The form of the session's `agent` parameter that carries them is `agent_with_overrides`.